A robotics lab sends key-rotation reminders and wants organization-wide Claude API keys routed to the lab manager, with all others going to project leads. For a long time the script needed a hand-kept list, because some keys looked identical in the Admin API.

In API version `2023-06-01`, a key's `workspace_id` is `null` both for a key scoped to the default workspace and for one scoped to the organization. Version `2026-10-21` removes `workspace_id` from API key list, retrieve and update responses and provides `scope`, which separates the two cases. A key scoped to any workspace, the default one included, has that workspace's real ID in `scope.workspace_id`. An organization key has this `scope`, with no `workspace_id` in it:

```json
{"type": "organization"}
```

The script can drop its manual list and send a key to the manager whenever its `scope` has that value.